**`id` and `display_name` in `anthropic_beta_tunnels`**

`id` and `display_name` are two read-only String attributes on each tunnel returned by the `anthropic_beta_tunnels` data source of the Anthropic Terraform provider (public beta). `id` is the tunnel's unique identifier and carries the prefix `tnl_`. `display_name` is a human-readable name of 1-255 characters, and it is null if no name has been set.

```hcl
data "anthropic_beta_tunnels" "all" {}

output "names_by_id" {
  value = { for t in data.anthropic_beta_tunnels.all.items : t.id => t.display_name }
}
```